**Why is the first item in my Usage and Cost Analytics API response from the middle of the week? Shouldn't it start with the oldest day?**

Oldest-first ordering belonged to the legacy Usage and Cost API, where `data` held time buckets (empty ones too) and each bucket's `results` entries mixed dimensions with metrics. In the beta Usage and Cost Analytics API, `data` is a list of rows ranked by `order_by`, which defaults to `total_tokens` for usage and `amount` for cost.

Each row states its own `starting_at` and `ending_at`, keeps dimensions in `group`, and keeps metrics in `usage` or `cost`. A combination without usage or cost produces no row at all. For chronological order, add `order_by=time&order=asc`.